# How to ship a standard set of Claude Code plugins to a team

A bundle is a Claude Code plugin that exists to pull in other plugins. Users run one `claude plugin install` command instead of installing each plugin separately.

**1. Write the manifest.** A plugin manifest needs only `name`, so a `name` plus a `dependencies` array makes a valid plugin. A platform team might put this in `.claude-plugin/plugin.json` for its backend engineers:

```json
{
  "name": "backend-standard",
  "version": "1.0.0",
  "description": "Standard plugin set for backend engineers",
  "dependencies": [
    "secrets-vault",
    "deploy-kit",
    { "name": "db-migrate", "version": "^3.0" },
    "oncall-runbook"
  ]
}
```

**2. Publish it** in the team's internal marketplace. You can publish a separate bundle for each role.

**3. Choose the reach.** Individual users can install the bundle themselves. To deploy it to everyone in an organization, an administrator adds it to `enabledPlugins` in managed settings.

**4. Grow the set later.** Add the extra plugin to `dependencies` and publish a new version of `backend-standard`.

**5. Get the addition to existing users.** When the marketplace doesn't auto-update by default, users have two routes:

- Turn on auto-update for the marketplace. The next auto-update moves the bundle to the new version and installs the added dependency. That install requires Claude Code v2.1.319 or later.
- Update by hand. Run `claude plugin update backend-standard` in a shell, then run `/reload-plugins` in an open session, which installs the newly added dependencies.